Whether the shared screen is visible in the Zoom plugin's Windows Custom UI example for the Zoom Meeting SDK depends on one test, `nShareSourceID > 0`. When it passes, the app points its share render (`pShareRender`, an `ICustomizedShareRender`) at that ID, picks a view mode and makes it visible:

```cpp
pShareRender->SetShareSourceID(nShareSourceID);
pShareRender->SetViewMode(CSM_FULLFILL);
pShareRender->Show();
```

When it fails, the app calls `pShareRender->Hide()` instead. This logic lives in the share render's event listener, in the callback `onSharingSourceNotification(unsigned int nShareSourceID)`. The example belongs to the anthropics/knowledge-work-plugins repository.